**We're planning a big batch on Claude Managed Agents. I assumed a workflow run can never create more than 1,000 threads, so I'm sizing a fixed array for that. Safe?**

Not safe. In Managed Agents dynamic workflows (beta), a workflow run, which spreads many-piece work across threads, has a limit of 1,000 threads over its whole life. A run that goes over the server's limit ends with this result:

```
result.error.type: "thread_limit_error"
```

The number of threads a run has might still pass 1,000, though, so that figure is not a hard ceiling. Let your bookkeeping grow beyond 1,000 entries, and detect the limit by checking for `thread_limit_error` in the ended run's result instead of counting threads yourself.